An engineering manager is drafting a one-page note telling her team when to let their coding assistant farm work out to separate helpers. She needs a short list of cases.

Anthropic's guide to Claude Code subagents, which are isolated Claude instances with their own context windows, names five kinds of work that benefit from delegation, each with a signal to watch for:

- Research-heavy tasks: gathering context requires reading dozens of files.
- Multiple independent tasks: sub-tasks have no dependencies between them.
- Fresh perspective needed: verification is needed without conversation history influencing the analysis.
- Verification before committing: a second opinion is warranted before committing code.
- Pipeline workflows: the work has sequential stages with clear handoffs.

The guide says that learning to recognize these categories makes the feature far more effective.